The default data retention behavior on a Claude Enterprise plan is indefinite retention. Chats and projects stay stored with no scheduled end date unless the organization sets a custom retention period. A Primary Owner or Owner can replace this default through the custom data retention controls, choosing a period of 30 days or more, after which the data is permanently deleted.